Carla's team has a script, `scripts/security-check.sh`, that vets shell commands. She wants it to inspect commands before they execute once someone starts a risky maintenance procedure, without wiring it into everybody's settings.

A Claude Code skill can carry the check in its YAML frontmatter as a hook, a handler that runs automatically at a lifecycle event:

```yaml
---
name: secure-operations
description: Perform operations with security checks
hooks:
  PreToolUse:
    - matcher: "Bash"
      hooks:
        - type: command
          command: '"${CLAUDE_PROJECT_DIR}"/scripts/security-check.sh'
---
```

The `PreToolUse` event with the `Bash` matcher applies the script to Bash tool calls. `${CLAUDE_PROJECT_DIR}`, wrapped in double quotes, is the directory the session started in. The hook doesn't run until Carla or Claude invokes the skill. A subagent would use the same format in its own YAML frontmatter.